The task list for Noor's research lab has one column: a name beside each job. Since an AI agent joined, that hasn't been enough. Nobody knows whether the name means "decides" or "writes the first version," whether the literature scan is weekly, or who reviews it.

The roster prompt in Claude Academy's course "Building Effective Human-Agent Teams" asks an AI for fuller entries. After describing the team and project, the prompt says:

```
For each job, say who leads (a named person or the agent) and who drafts or prepares. Add how often it runs and how the work gets checked.
```

Each job therefore carries four details: its lead, its drafter or preparer, its frequency, and its check. The lead is either a specific named person or the agent. Noor's literature scan might be led by her, prepared by the agent, run weekly, and checked by a postdoc.